**Why a parser cannot assume one block equals one field in Claude's cited output**

A parser that treats each block as a complete field will misread cited extraction results from the Claude API. In one layout, the label `"grass_color: "` arrives uncited, the value `"green"` follows in its own block with citations, and the next block, `"\nsky_color: "`, begins with the newline. In another layout, a single cited block contains the name and value together as an entire line. Either arrangement can appear among the `text` blocks of the response's `content` array, so code should handle both by looking at each block's `citations` list separately from line boundaries.